**Is DataHub something I can add to Claude, or is it a separate thing entirely?**

You can add it to Claude. DataHub appears in the Claude marketplace on claude.com as a plugin, with the tagline "Connect AI agents to enterprise data & context" and an "Add to Claude" button. The plugin is built around DataHub's MCP server, the component that exposes a set of tools an AI agent can call. Those tools cover tasks such as searching datasets, tracing lineage and managing glossary terms, with names like get_entities, get_lineage and create_glossary_term.